Before committing to a review tool, the developer of a Claude newsletter builder wants to know how teammates will see each input: logos, email templates, rate cards and Word briefs. Claude Platform's hillclimb eval report picks the display from an `Attachment`'s `kind`, a field of the v2 state schema.

- `image` and `svg` render inline, which suits the logos.
- `html` appears in a sandboxed scrollable iframe, so a template can be viewed as a page.
- `pdf` uses the browser's native viewer in a scrollable embed.
- `json`, `text` and `code` go in a `<pre>` block.
- `file` (docx, pptx or anything else) and `url` show as a download/open chip, so the Word brief is not previewed.

All kinds come with a Hide/Show toggle. The size rule still applies to paths: under 2 MB they are inlined at build time, and larger ones become a download chip.